**Accounting for every token sent in a cached request**

Text sent in a Messages API request with prompt caching ends up in one of three groups. Some is read from the cache and counted in `cache_read_input_tokens`, some is written to the cache and counted in `cache_creation_input_tokens`, and the uncached rest is counted in `input_tokens`. In an example turn with 14,050 read, 680 written and 4 uncached, adding the three gives the full size of what was sent. All three numbers arrive in the response's `usage` field, which Python SDK code can print:

```python
print(response.usage)
```